Someone building a language-tutoring app on Claude has run an eval once, on the current prompt, and has no alternative version to compare. He wants to browse how each practice conversation was graded and wonders whether a report is worth building yet.

It is. The claude-api skill's `/claude-api build-eval` workflow produces `.claude/hillclimb/<flow>/report.html`, where `<flow>` names the eval. A variant is one version of the app under test, and the baseline is the starting one. When the baseline is the only variant on disk, the report renders as a pure eval viewer: a table of cases plus transcripts he can click through to.

The builder affects that last part. The full builder, `build-report.mjs`, gives click-through transcripts, while the lite builder, `build-report-lite.mjs`, gives links to the trace files.